AWS account linking gives one linked cloud account that covers two platforms in that account, Amazon Bedrock and Claude Platform on AWS. The link proves to Anthropic that you administer the account, so programs that your organization is approved for can apply there. Where the link begins depends on the goal. For Enterprise Frontier Safeguards (EFS) or zero data retention (ZDR) on Amazon Bedrock, start it from AWS. If the ZDR is for your company's own use, ask your Anthropic account team how to start.